# Worked example: reading a Claude Enterprise organization's Claude Code settings

An administrator of a Claude Enterprise organization calls the Compliance API endpoint `GET /v1/compliance/organizations/{organization_id}/settings` and notes these boolean values:

| Setting | Value |
|---|---|
| `claude_code_desktop_enabled` | true |
| `claude_code_web_enabled` | false |
| `claude_code_fast_mode_enabled` | true |
| `claude_code_workflows_enabled` | false |
| `claude_code_security_enabled` | true |
| `claude_code_managed_settings_group_based` | true |
| `claude_code_metrics_logging_enabled` | true |
| `claude_enterprise_claude_code_zero_data_retention_enabled` | false |
| `claude_code_review_enabled` | false |
| `claude_code_review_tips_enabled` | false |

The first five rows describe availability. Members can use Claude Code in the Claude desktop app and can use fast mode, but cloud sessions and dynamic workflows are off. Claude Security is on.

The next three describe configuration and data. Groups of members have their own Claude Code managed settings in place of one configuration for the whole organization. Claude Code sends usage metrics for the organization's analytics, which is the admin setting "Claude Code analytics". Zero data retention does not apply to Claude Code at the organization level. That last flag is reported for Claude Enterprise organizations, and a retention setting on an individual workspace would not show in it.

The final two concern pull requests. Claude does not review them through Code Review ("Allow code review" is off) and adds no tips about Code Review to them ("Show tips on pull requests" is off). Members can nonetheless start reviews from Claude Code.

Limits from a member's role are not part of these values.